`.audit-key` is the file that holds a session's signing key in Claude Desktop on third-party (3P), and it sits beside the session audit log, `audit.jsonl`. When the app has this key for a session, each log entry carries a keyed hash (HMAC) linked to the signed entries before it. Without a key, entries are unsigned. The signing has two limits: the app doesn't check the hashes, and they don't reveal entries that were removed from the end of the file.